Earlier work feeds into each new Privacy Impact Assessment (PIA) in Anthropic's claude-for-legal privacy-legal plugin. A vendor's `dpa-review` findings shape the analysis of retention, cross-border and subprocessor risk. A `use-case-triage` result provides the starting point through its risk rating, mandatory conditions and called-out concerns. Previous PIAs on the same or an overlapping activity are picked up too. The `pia-generation` skill finds these by searching the outputs folder for the same feature, activity or counterparty before drafting, and it cites any that turn up.